Bug reports for Sana's Unreal collaboration tool make little sense together. In some Zoom sessions an event seems to fire several times, and in others it never arrives. As technical lead, she needs a hypothesis to hand to her team.

The Meeting SDK Unreal preflight runbook in the Zoom plugin of Anthropic's knowledge-work-plugins repository offers one in its fast decision tree: random event behavior points to listeners that were attached multiple times or detached too early. A listener is the handler code registered to receive SDK events.

Sana asks the team to find every place where a listener is added or removed. The same runbook indicates where those calls belong: event handlers are registered when the SDK is initialized, and listeners and subscriptions are removed during component or app teardown. Any repeated attachment, or any removal before teardown, is a suspect.